**Q: I keep hearing about a prefix check on Claude Fable 5.2. We have one app on the Claude Agent SDK and another that assembles `messages` by hand. Which should I worry about, and can in-progress chats move over?**

Focus on the hand-built one. The prefix check catches mid-conversation edits to `system`, `tools`, or earlier messages when thinking blocks are sent back. Nothing changes when Claude Code, claude.ai, Claude Managed Agents, or the Claude Agent SDK manages the conversation history. Code that builds the `messages` array itself needs a review of what it changes between requests.

Existing Claude Fable 5.1 or Claude Opus 5.5 conversations can continue on Claude Fable 5.2. If you changed `system`, `tools`, or earlier messages in such a conversation, it can get the 400 error.